**Incident write-up: three seat counts for one organization**

*What happened.* A company with 34 members in its Claude organization saw different headcounts in three internal tools. All three read members through the Claude Admin API, the organization-management API that SDK releases from August 26, 2026 on expose under a beta accessor and that the `ant` CLI exposes under `ant beta:organization`.

*The Ruby report.* It called `client.beta.organization.users.list(limit: 10)` and counted `.data`. In the Ruby SDK `.data` holds only one page. The repaired version auto-pages, so that the SDK fetches the later pages during iteration:

```ruby
count = 0
client.beta.organization.users.list(limit: 10).auto_paging_each { |user| count += 1 }
```

*The PHP intranet widget.* It counted the result of `->getItems()`, which likewise covers a single page. The auto-paging method is `->pagingEachItem()`, available from PHP SDK version 0.55.0 on, so the team confirmed the installed version before changing the code:

```php
$count = 0;
foreach ($client->beta->organization->users->list(limit: 10)->pagingEachItem() as $user) {
    $count++;
}
```

*The shell spot check.* An engineer ran `ant beta:organization:users list --limit 10` and expected the flag to set the page size, with `--max-items` as the cap, because most `ant` list commands behave that way. The Admin API lists for members, invites, workspaces, workspace members and API keys are the exception: on those, `--limit` caps the results. The command returned ten members as instructed, which seemed to confirm the faulty Ruby and PHP figures.

*Outcome.* With `.auto_paging_each` and `->pagingEachItem()` in place, both tools counted all 34 members. The runbook now notes that `--limit` is a cap on those five CLI lists.